Eager to get back to his subtitle-generation tool, a developer wants to reuse the terminal where he just managed his Claude Console organization. He also worries that his other terminals lost their API key during the admin sign-in with the `ant` CLI.

They didn't. These two steps changed environment variables only in the shell where they ran:

```bash
unset ANTHROPIC_API_KEY
export ANTHROPIC_AUTH_TOKEN=$(ant auth print-credentials \
  --profile admin --access-token)
```

That shell still sends the exported `org:admin` token, the organization-management credential, on every SDK and CLI call. Closing the shell undoes both changes. To keep it open, he runs `unset ANTHROPIC_AUTH_TOKEN` and, because his tool uses a key, sets `ANTHROPIC_API_KEY` again. The CLI's active profile is a separate matter: the sign-in made `admin` active for all his shells, and he switches that back on its own, for example with `ant profile activate default`.